**Leaf workers of the Pitch Agent template**

The Pitch Agent managed-agent template, part of Anthropic's anthropics/financial-services repository on GitHub, has three leaf workers, meaning subordinate agents that each take one part of the pitch-deck job. They are named `researcher`, `modeler` and `deck-writer`. Exactly one of the three holds the `Write` tool, and that worker is `deck-writer`. Neither `researcher` nor `modeler` is given `Write`.